Walt's coffee roastery has a new look, and he has two questions. Will he have to sit through the full setup again, and will last quarter's reports switch to the new colors? The brand-style skill in Anthropic's Small Business plugin answers no to both. It tells Claude not to re-run the whole onboarding interview, because the skill changes look and delivery and nothing else. In its words, an owner who says "update my brand" is "not signing up for onboarding again." It also tells Claude not to restyle old deliverables. The change applies from then on, so Walt's next page uses the new brand while his earlier documents stay as they were, and Claude is never to claim that past documents were updated.